**Q: Suppose a symlink points somewhere srt can't look at, say because a directory above the target isn't searchable. Does a Linux `denyRead` glob still protect what's behind it?**

Not necessarily. During `denyRead` expansion on Linux, Anthropic Sandbox Runtime (srt) does not follow a symlink whose target cannot be looked at. The outcome depends on how the pattern relates to the link. If the pattern would pass through the link to match something deeper, nothing is denied for it, and whatever lies behind it is left unmasked. If the link is itself a match for the pattern, srt still denies it, under the link's own spelling.